**Writing alert text for five fallback credit errors**

An alert is most useful when it tells the reader what to do next. The wording below suits a service that uses fallback credit (Claude API, beta header `fallback-credit-2026-07-01`), in which a credit token from a refused request accompanies the retry on another model. Every message starts with `fallback_credit_token:`.

**`redemption temporarily unavailable`.** Suggested text: "Token check is down for the moment. Repeat the identical request with the identical token inside the 5 minutes." This one arrives as a 529 `overloaded_error`, unlike the other token errors, which are 400 `invalid_request_error` responses. The SDK already retries the 529.

**`Input should be a valid string`.** Suggested text: "We sent the token as an object without `fallback-credit-2026-07-01`. Add the beta or send a string." Both forms are valid, but the object form depends on that beta.

**`was issued on a different platform`.** Suggested text: "Token and retry are on different platforms. Route the retry to the platform that issued the token, or remove the token."

**`has already been redeemed; retry without it`.** Suggested text: "This message thread token is spent. Send the next attempt with no token." Such a token works one time only.

**`cannot be redeemed from a sandbox with restricted network access; retry without it`.** Suggested text: "The retry came from sandboxed code with limited networking. Repeat it with no token."

Of these five, only the 529 calls for resending the request untouched. The other four need a changed request or route first.